Inference hooks extend to voice mode with two caveats. Prompts and tool calls from a voice conversation are sent to the Claude Enterprise organization's endpoint, the AI security server that allows or denies requests, but a small share of tool calls isn't sent. Hooks therefore shouldn't be the only control for voice. The second caveat concerns denials: the voice call usually ends with a general error message, and the deny reason that the server supplied isn't shown.